# Troubleshooting: the multi-document agent answered from the wrong place

**Applies to:** the LlamaIndex (Python) setup from the Claude Cookbook notebook "Multi-document agents" (March 2, 2024), where each city has a `ReActAgent` configured with Claude Opus 5.5 (`claude-opus-5-5`) and two tools, `vector_tool` and `summary_tool`.

**Symptom:** an answer seems to concern another city, or reads like a summary when you wanted one fact.

**Background:** routing has two stages. The top-level query engine selects one city's agent, and that agent selects a tool. Both the engine and the agents are built with `verbose=True`, so the trace exposes each stage.

**Check the agent.** Find the lines that begin the trace:

```text
Retrieval entering Chicago: ReActAgent
Retrieving from object ReActAgent with query Give me a summary on all the positive aspects of Chicago
```

The city after "Retrieval entering" is the agent that actually ran. Trust it over code comments: the notebook's comment above this query says "should use Seattle agent", yet the trace shows Chicago.

**Check the tool.** The agent prints its loop as labelled steps: Thought, Action, Action Input, Observation, and then a closing Thought with an Answer once it needs no further tools. Action holds the tool name, and Observation holds what the tool returned.

**Check what the tool was asked.** Action Input has the shape `{'input': '...'}`, and it need not match the user's words. In the Chicago run the tool received:

```text
Action Input: {'input': 'Provide a summary of the positive aspects and attributes of the city of Chicago'}
```

Compare this reworded input with the original question to see whether the meaning survived, then compare the Observation with the Answer.